# Questions and answers: who runs a tool on the Claude API?

**Does Claude execute tools itself?**
No. The model never runs anything on its own. It produces a structured request, and either the developer's code or Anthropic's servers carry out the operation. The result then returns to the conversation.

**A web search seemed to happen inside one request. Didn't the model run it?**
Anthropic's servers ran it. `web_search` is a server-executed tool, and such tools have their own loop inside Anthropic's infrastructure. On a turn that calls only server tools, that loop usually performs the operation and passes the output to the model before the application gets a response. One request can trigger several searches.

**How can the application see what happened on the server?**
The response includes `server_tool_use` blocks, which show what ran and what came back. Execution is typically over by the time the application reads them.

**What is left for the application to do?**
In the common case it has two jobs: enabling the tool in the request and reading the final answer. It takes no part in the execution loop.

**Can the application assume that server work is always finished?**
It can't, and two main exceptions apply. In the first, the server-side loop pauses and the response carries `stop_reason: "pause_turn"`. The application re-sends the conversation with the paused response included, and the model continues. In the second, Claude calls a client tool, meaning one that the application runs, in the same group of parallel calls as a server tool. The response has `stop_reason: "tool_use"`, and the API runs the server tool only after the client tool results come back.